Every Monday, Devon opens Claude and pastes the same long note explaining how his operations team wants its weekly report structured. His teammates keep their own copies of the note, the copies have drifted apart, and the reports no longer match.

A skill fits this. In Claude, a skill is a folder of instructions, scripts, and resources that Claude loads when a task calls for it. Devon can put the team's reporting steps and conventions into that folder. The workflow is then packaged, so Claude runs it the same way each time, and nobody has to repeat the conventions in each new conversation. In a Claude Enterprise organization, members can use skills only after both Skills and the "Cloud code execution and file creation" setting are on in Organization settings.